Hiroshi is building an agent on the Claude API to migrate a large website over several days. Every morning he pastes in a hand-written recap of which pages are done, because each new session begins blank.

Memory, also called structured note-taking, removes that chore. The agent regularly writes notes that persist outside the context window and pulls them back in later. With minimal overhead, this preserves progress and critical context that would otherwise be lost across dozens of tool calls or across context resets. A reset can be a new session, or it can follow compaction, when the transcript has been replaced by a summary. In either case the agent reads its own notes and continues.

Hiroshi gives the agent the memory tool, `memory_20250818`, which needs no beta header. He implements the storage backend himself, so he controls what is stored and for how long.